The footnote popups in a museum guide app have become walls of text. A visitor asks when a painting was acquired, Claude answers in one sentence, and the footnote shows the entire catalogue essay.

The cause is in the request. The app uses the Claude Messages API and passes each essay in a `search_result` content block, the format for giving Claude your own citable content, but it places the whole essay in one text block of the `content` array. A text block is the smallest unit Claude can cite, so every citation of that result returns the full essay in its `cited_text` field.

That arrangement suits a product that wants the complete passage each time. For short footnotes, the developer splits the essay into several `{"type": "text", "text": "..."}` entries in `content`, such as one each for provenance, technique and biography. Citations can then cover only the relevant blocks.